Suppose you already created an MCP tunnel in the Claude Console and want a Helm install on Kubernetes to use it. Record its ID, which starts with `tnl_`, and put it in the `tunnel.id` key:

```yaml
tunnel:
  id: "tnl_..."
```

If you would rather have a new tunnel made at install time, leave that key empty; this works when the chart has programmatic access through Workload Identity Federation. MCP tunnels on Claude Platform are in research preview.